**Worked Example: From a First Prompt to `dataset.json`**

A developer following the Claude Academy course "Claude with Google Cloud's Vertex AI" wants to measure a prompt that helps users write AWS-specific code. A custom evaluation workflow for Claude opens with two moves: write an initial prompt, then generate test data to see how well it performs.

The developer starts with version one of the prompt, a Python f-string:

```python
prompt = f"""
Please provide a solution to the following task:
{task}
"""
```

The template needs values for `{task}`, and these come from a dataset of test cases. The developer runs `generate_dataset()`, the course's function that asks Claude to write AWS-related tasks and returns them as parsed JSON. In the lesson, Claude returned three tasks. The first asked for a Python function that extracts the AWS region from an ARN. The second asked for a JSON configuration for an AWS Lambda function. The third asked for a regular expression that validates an AWS S3 bucket name.

To keep these cases for later steps, the developer writes them to a file:

```python
import json

dataset = generate_dataset()

with open('dataset.json', 'w') as f:
    json.dump(dataset, f, indent=2)
```

This creates `dataset.json` in the notebook directory. During evaluation each saved task takes the place of `{task}`. With the first case, Claude receives the following text:

```
Please provide a solution to the following task:
Create a Python function to extract the AWS region from an ARN
```